**Last I checked, Claude Desktop had no admin setting for IPv6 in its workspace virtual machine. Still true?**

No. Claude Desktop v1.52386.0, released 2026-09-10, added a managed configuration key for it: `coworkVmIpv6Enabled`, a boolean that enables IPv6 in the workspace VM. That name is the MDM key, which you deploy by plist or registry through device management. For JSON delivery, meaning a local configuration file or bootstrap remote configuration, the name drops the `cowork` prefix and moves under `workspace`, so the path is `workspace.vmIpv6Enabled`:

```json
{
  "workspace": {
    "vmIpv6Enabled": true
  }
}
```